A freelance analyst has been burned before by a dashboard chart whose query broke the moment a client opened it. Before he lets an assistant write queries against a client's data, he wants to know whether it can check its work as well as run it.

The CorralData connector in the Claude marketplace lists four tools for SQL and queries:

```
execute_sql
get_query_context
lint_sql
validate_widget_query
```

The listing says the connector lets Claude run and validate SQL. Going by the names, `execute_sql` runs a query and `get_query_context` fetches context for one, while `lint_sql` checks SQL and `validate_widget_query` validates the query behind a widget, one of the CorralData objects Claude can read and write. He asks for the query in natural language via AskCorral, and these are the tools Claude has available for it.